A podcast-transcript pipeline begins seeing tool calls refused that look ordinary. The developer's alert labels every refusal "dangerous command", which sends him hunting for a problem in the agent's inputs.

Under the `auto` permission policy in Claude Managed Agents (beta), the server evaluates each call, and a denial doesn't always mean a risk finding. The outcome and the `reason_code` inside the tool use event's `evaluation` object have to be read together:

| Outcome | `reason_code` | What happened |
| --- | --- | --- |
| `ask` | `indeterminate` | No determination was reached, so the call paused for approval. |
| `deny` | `high_risk` | The server evaluated the call as high-risk. |
| `deny` | `indeterminate` | The call was denied without a determination. |

The last combination occurs, for example, when the organization is out of credits or at a spend limit. If his events show `deny` with `indeterminate`, credits and spend limits are worth checking.